**Q: Odd one. In our Claude Desktop on third-party (3P) telemetry, some `user_prompt` events just say `<REDACTED>`, though we capture prompts. Nobody typed that. What's going on?**

One source of such events is background agents. When an agent that Claude runs in the background finishes, Claude Code passes the agent's final response back to the conversation as a prompt. If you've set `OTEL_LOG_ASSISTANT_RESPONSES` to `0` to redact model responses in the OpenTelemetry export, the `user_prompt` event for that prompt holds `<REDACTED>` in place of the text. With traces (a beta feature) turned on, the prompt's trace span does the same.

The app version matters here. Before Claude Desktop 5.11492.5, your collector can receive the agent's text both in the event and on the span, even with the variable set to `0`.